KMS permissions in the Amazon S3 setup for Enterprise Frontier Safeguards (EFS, beta) customer-owned storage are bounded in two ways. Each permission applies only to the KMS key that the setup file creates for your bucket. In addition, `kms:GenerateDataKey` and `kms:Decrypt` carry the `kms:ViaService` condition, set to Amazon S3 in your bucket's region. The result is that a role encrypts and decrypts with the key through Amazon S3 alone and can't do so by calling AWS KMS itself.